**`relay authenticated`: a statement about the token**

`relay authenticated` is logged by the `tunnel-client` service of a Claude Enterprise MCP tunnel on Docker Compose when Anthropic has accepted the connect token. The lines should also list your route names, the names given to the servers in the config files. The message is not evidence that the tunnel domain and the certificate are correct. That proof comes only from a real tool call made through the tunnel.